**Java SDK v3, gateway in front of the Claude API. `.apiKey()` plus `.authToken()` throws at `build()`. What's the replacement?**

That `IllegalStateException` is expected, since a v3 builder accepts at most one of `apiKey`, `authToken` and `configurationProvider`. Java v2 sent both the key and the token, each in its own header. To get a gateway token and an API key onto the same request in v3, set both headers yourself:

```java
AnthropicClient client = AnthropicOkHttpClient.builder()
    .putHeader("Authorization", "Bearer " + gatewayToken)
    .putHeader("X-Api-Key", apiKey)
    .build();
```

Then configure the gateway to strip its `Authorization` header before it forwards the request. The Claude API expects one credential for each request, which in this arrangement is the key in `X-Api-Key`.